**Q: Numbers, please. How much does showing a Claude agent a clock actually save?**

It depends heavily on the workload. Anthropic measured two changes together: telling the agent that time matters, and showing it the elapsed time on every request.

On the DRACO research benchmark, a single Claude Opus 5.5 agent at `medium` effort took 47% less time and cost 60% less on the median task. Its average score was 4.1 points lower.

The other two benchmarks showed much smaller time savings. The typical task took 14% less time on HLE and 7% less on an internal physics set, where the score was 3.0 points lower. Since the results range this widely, measure the saving and the score on your own tasks before you adopt the changes.